"It already asks for help most of the time, so a reminder can only hurt." That is one engineer's objection on a team whose agent browses the web for vintage camera listings on Claude Haiku 4.5.

The test results don't make that a rule. The agent uses the advisor tool, in beta on the Messages API with header `advisor-tool-2026-03-01`, through which an executor model consults a stronger advisor model. The reminder is the mid-conversation nudge, a user message added when no advisor call has occurred yet. Anthropic tried a turn-2 nudge on a browse workload whose baseline call rate was already 86 percent. Advisor use went up, and task performance did not suffer.

The harm seen in those tests was tied to timing: workloads whose first call normally came at turn 7 or later showed a correlated 3 to 4 percentage-point drop. The team should log when its executor first calls the advisor, then decide.